Anish Chadalavada, co-founder of the marketing execution platform Gradial, described the market his company serves in Anthropic's customer case study. "Enterprise marketing teams don't have a creation problem," he said. "They have an execution problem." He added that existing software tools don't understand or integrate with the workflow context needed to solve that problem. Gradial's AI agents handle the operational work between a marketing brief and a live campaign.